Users of Fatima's developer portal ask which repositories they have and see a raw dump of data. Her backend runs the GitHub tool correctly, then prints whatever comes back straight into the chat window.

One step of the MCP flow is missing. In that flow, the MCP server, which provides the tools, returns its data in a CallToolResult, and the MCP client, the bridge inside Fatima's server, passes it along. Receiving the data is not the end of the exchange. Her server then makes a follow-up request to Claude, sending the tool results as part of a user message. With those results, Claude has the information it needs to formulate a complete response about the user's repositories. Fatima changes her backend to make that second request and to display Claude's answer.